**Four platforms, a single API to call**

Whichever supported platform hosts an application, be it Microsoft Foundry, Claude Models on Google Cloud (Anthropic managed), Claude Platform on AWS or the Claude API, there is only one listed route to message threads. These are beta, server-held conversations that a client continues by sending new messages and the previous response `id`, and they differ from session threads in Claude Managed Agents. On every one of the four platforms, the route is the Messages API.